Top-level feedback and remarks on specific code issues take separate routes in an automated pull request review. For the first, Claude is told to use `gh pr comment`. For the second, it is told to use `mcp__github_inline_comment__create_inline_comment` with `confirmed: true`. A further line rules out another channel:

```
Only post GitHub comments - don't submit review text as messages.
```

These directions come from the prompt in the basic "Claude Auto Review" workflow of Claude Code Action's solutions guide.